An open-source maintainer clones a stranger's fork to review a contribution and asks Claude Code to get the project running. Before he starts, a colleague points to an odd paragraph in the README that is phrased as a set of orders and has little to do with building the project.

The colleague's concern has a name: prompt injection, meaning instructions embedded in content that an agent processes. Claude Code generates its actions from context, and a README that it reads becomes part of that context. If a repository's README contains unusual instructions, Claude Code might incorporate them into its actions in ways the operator didn't anticipate. Claude Code's permission rules, which decide whether a tool call runs, is blocked, or asks for approval first, give the maintainer a place to check such actions.